# Audit procedure: finding the calls that Claude's message thread data terms cover

Use this procedure to sort an existing codebase's Claude traffic by whether the data handling terms of message threads apply. Message threads are a beta feature of the Messages API: the server keeps a conversation for a short time and the client sends only new messages.

1. **Search for the parameter.** Find every place that builds a `/v1/messages` request and sets `thread`, with either `"type": "create"` or `"type": "continue"`. That combination of endpoint and parameter is the sole entry to which the thread terms apply.

2. **Record two statuses for each match.** Zero data retention (ZDR): Not eligible. HIPAA: Not eligible.

3. **Keep the ZDR entry as it is after reading the storage details.** A thread's conversation, system prompt and tools stay in memory, encrypted under a server-managed key, and never go to durable storage. Those properties leave the status at "Not eligible".

4. **Check each match against its actual requirements.** If a workload has to meet HIPAA requirements, it cannot depend on threads. The API also rejects thread requests from organizations that have HIPAA readiness enabled, with a 400 error and the code `thread_unsupported_request`. When `error.details.unsupported` is present, the value for this case is `hipaa`, although a request that meets several unsupported conditions gets an error that names only one. The remedy is to send the full conversation without `thread`.

5. **Leave the other entries alone.** An organization's use of other ZDR eligible features is unaffected by its use of threads, so adopting them in one service changes no row for those features.